**How to build a log of admin configuration events**

This procedure uses the Claude Compliance API to list who changed directory sync, organization discoverability and CMEK external keys.

**1. Pick the activity types.** For directory sync, take `org_directory_sync_add_initiated`, written when sync setup is initiated, and `org_directory_sync_deleted`, written when the sync is deleted. For discoverability, take `org_discoverability_enabled`, `org_discoverability_disabled` and `org_discoverability_settings_updated`, which record an admin enabling it, disabling it and updating its settings. For keys, take `org_external_key_created`, which signals that a CMEK external key config was created.

**2. Query the feed.** Pass the types to `GET /v1/compliance/activities` through `activity_types[]`:

```
GET /v1/compliance/activities?activity_types[]=org_directory_sync_deleted&activity_types[]=org_discoverability_disabled
```

**3. Read every page.** A page can hold fewer than `limit` activities while `has_more` is `true`, so continue until `has_more` is `false`.

**4. Extract the shared fields.** These activities always include `actor`, which is an `APIActor`, `UserActor`, `UnauthenticatedUserActor` or one of 9 other actor types. The `type` value defaults to the activity's name. `id` and `created_at` are optional strings, and `organization_id` and `organization_uuid` may be absent or `null`.

```python
def row(activity):
    return {
        "type": activity.get("type"),
        "actor": activity["actor"],
        "created_at": activity.get("created_at"),
        "organization_id": activity.get("organization_id"),
        "external_key_id": activity.get("external_key_id"),
    }
```

**5. Interpret the last column.** Among these six types, only `OrgExternalKeyCreated` supplies `external_key_id`, the tagged ID of the created config. The directory sync and discoverability objects listed above define nothing beyond the shared fields.